**Claude requests from my Go app don't show up in our observability platform, though I heard the SDK does tracing. What has to be in place?**

Start with the tracer provider. The Anthropic Go SDK emits OpenTelemetry spans on one condition: your application has registered an OpenTelemetry tracer provider. With a provider registered, the SDK produces a span for each request that it sends, so you don't create those spans by hand around calls such as `client.Messages.New()`.

Emitting spans and delivering them are separate steps. The spans also have to be sent on to your observability platform, which Anthropic's guide "Set up OpenTelemetry with the Anthropic SDK" walks through.